**Q: Can a bot built on the Zoom Windows Meeting SDK post bullet points or a quotation in meeting chat, and which calls do that?**

It can. Lists and quotes are range styles on `IChatMsgInfoBuilder`, the builder that puts a chat message together before it is sent. According to the Windows chat example in the partner-built Zoom plugin, found in Anthropic's knowledge-work-plugins repository, `SetBulletedList(start, end)` applies the bulleted list style and `SetNumberedList(start, end)` applies the numbered list style. The quote method has a less predictable name: it is `SetQuotePosition(start, end)`. All three take just a start and an end position, with no attributes argument of the kind that `SetFontColor` or `SetParagraph` needs. Those positions are 0-indexed and count characters.